Priya leads the engineering group at a freight brokerage. Their assistant has a dispatcher agent that hands each request to one of several specialists, and she wants to see what it would take to have one agent do the work instead.

Anthropic's single agent loop kit addresses that move. It lives in the GitHub repository `anthropics/single-agent-loop-kit` under the Apache-2.0 license. It is a starter kit for taking a multi-agent system, meaning a router or orchestrator placed in front of specialist subagents, toward one agent loop that loads skills and tools on demand.

Before building on it, Priya should note the warning in its README: "Reference implementation. Not maintained and not accepting contributions." She can study it and copy from it, but nobody is maintaining the code, and a fix she writes cannot be contributed back to the repository.